A data engineer named Tomás writes his pipeline tooling in Python and wants a human to sign off when his agent, built on the Claude Agent SDK, tries something that hasn't been approved yet. He needs to know where that sign-off function plugs in.

In the Python SDK, he writes an async function with three parameters (the tool name, the tool's input and a context object) and hands it to `ClaudeAgentOptions` through the `can_use_tool` option. `ClaudeAgentOptions` is imported from `claude_agent_sdk`.

```python
from claude_agent_sdk import ClaudeAgentOptions


async def handle_tool_request(tool_name, input_data, context):
    # Prompt user and return allow or deny
    ...


options = ClaudeAgentOptions(can_use_tool=handle_tool_request)
```

The body of `handle_tool_request` is where Tomás prompts the user and returns an allow or deny result. The same callback also receives Claude's clarifying questions. On Python SDK versions before 0.2.140, a `PreToolUse` hook returning `{"continue_": True}` is needed as well, to keep the input stream open for the callback.